**Start from the provider when a CMEK key check fails**

Which key management service holds your key determines where to look after a failed check of a customer-managed encryption key (CMEK), since AWS KMS, Google Cloud KMS, and Azure Key Vault each have their own causes. How you launched the check makes no difference to what was tested: the Admin API's validate call, the **Add** button on claude.ai, and the **Verify** button in the Claude Console all run the same one. In the Claude Console, the failure is labeled **Connection failed**.